An IT administrator is asked each month how many tokens the company's staff used on Claude, and she has been collecting rough guesses from team leads. Because her company is on a Claude Enterprise plan, the Claude API can report this directly. The Get Token Usage Over Time endpoint, `GET https://api.anthropic.com/v1/organizations/analytics/usage_report`, returns the organization's token usage in time buckets of a minute, an hour or a day. It is available to organizations on a Claude Enterprise plan, and the call needs an API key with the `read:analytics` scope.

One warning applies before she writes any code. This endpoint is one of the legacy Claude Enterprise usage and cost reports. Since she is building something new, she should use `GET /v1/organizations/analytics/usage` in the Usage and Cost Analytics API instead.